**`smart_reports_attribution_enabled`**

`smart_reports_attribution_enabled` is a setting that may appear in the Claude Compliance API's effective organization settings response, returned by `GET /v1/compliance/organizations/{organization_id}/settings`. It can be omitted when the API key was not created in the requested organization. For that reason, a response that lacks `smart_reports_attribution_enabled` does not mean the setting is off.